A controller at a crypto treasury firm is looking at a dashboard of wallets whose ledger balances disagree with on-chain balances. She wants to fix one row and wonders whether clicking its button changes her books.

It doesn't. In the `tres-recon-gaps` skill of the TRES Finance plugin for Claude Code, the HTML dashboard is a pure display that makes no HTTP requests. Each row has two buttons, **↳ Plug** and **⟳ Auto-fill**, and clicking one copies a ready-made prompt to the clipboard. She triggers the action by pasting that prompt into the Claude chat.

The skill instructs Claude to run the matching GraphQL mutation, the write operation sent to TRES Finance, immediately on receiving such a prompt, with no further confirmation. The skill's reasoning is that the user already chose the action in the dashboard. For the controller, the paste is therefore the step that commits the change.